The smb-onboard skill in Anthropic's Small Business plugin tells Claude always to show the owner what it found on their website before storing anything, and to keep that summary short. Its website-research reference reasons that a wall of extracted facts is worse than the interview it was meant to replace. The sample summary begins:

```
Read your site. Looks like: commercial HVAC repair and maintenance, Denver
metro, same-day service is a big deal to you — it's on every page. Found a
deep green and a slab serif in your branding.
```